A ski resort's operations manager is asked to check how morning snow reports, written by Claude from uploaded weather charts, were scored in a trial run. She opens `report.html`, sees a row for each case, and wonders where the actual conversations are.

She has the lite version of the report from the `/claude-api build-eval` workflow. In the lite report, every per-case row links to that case's trace file, which records the exchange. To check the grading, she opens two or three traces and reads the exchange in each.

The weather charts need an extra step. They are case artifacts, and with the lite report the developer names their paths in the handover message. That should happen before anyone asks her to approve the grading, since she needs the charts to judge whether a score is fair.